**Which errors should my role-update code handle, and where is the code in the response?**

I've written plenty of API clients and usually branch on the HTTP status alone. For the Claude API call that changes an organization member's role, is there anything more specific than that?

**Answer:** There is one specific code listed. The Update User endpoint (`POST /v1/organizations/users/{user_id}`) can return `sandbox_egress_restricted` with HTTP status 403. To detect it, parse the response body and read `error.details.error_code`, the field that holds this value. The endpoint can also return the Claude API's general HTTP errors, as any method can, so keep your status-based handling and add a check of `error.details.error_code` when a 403 arrives.